On her second week as a junior accountant at a furniture manufacturer, Lena is told to check that each summary balance agrees with the detail behind it. She doesn't know which report to pull for which account.

Her task is a GL-to-subledger reconciliation. According to the reconciliation skill in Anthropic's finance plugin (anthropics/knowledge-work-plugins), it compares the general ledger (GL) control account balance to the detailed subledger balance. The skill lists the common pairings:

- Accounts receivable against the AR subledger aging
- Accounts payable against the AP subledger aging
- Fixed assets against the fixed asset register
- Inventory against the inventory valuation report
- Prepaid expenses against the prepaid amortization schedule
- Accrued liabilities against accrual detail schedules

So for the company's machinery Lena pulls the fixed asset register, and for its stock of finished tables she pulls the inventory valuation report.